The tool-data size cap in session transcripts from Anthropic's Compliance API defaults to 10,000 bytes. It is applied item by item: once to each `tool_use` input and once to each `text` entry in a `tool_result`. Up to about 1 MiB each is available on request. Local sessions (on users' machines) and remote sessions (in the cloud) follow the same limit.